Billed categories matter in server-side fallback when a model declines before writing any output: such an attempt is charged only if its refusal falls in one of those categories. Two other cases are never charged. One is an attempt that sticky routing skipped (sticky routing passes over the first model on later turns), and the other is an attempt that couldn't start. Server-side fallback is the Claude API's beta feature for retrying a refused request on another model.